# Glossary: Labels and Flags That quote-build Puts on Degraded Quotes

When data is missing, the quote-build skill in the Claude for Manufacturing plugin marks the gap. Each entry gives a label and the condition that triggers it.

**Supplied rather than sourced.** This describes the whole cost buildup when the ERP (NetSuite or Infor M3) is unavailable. With no standard cost, actual cost or purchase-price history to read, Claude is told to request material prices and rates directly.

**"standard cost (3rd preference, no actual-cost comparable)".** This marks a buildup made from standard cost because closed-work-order cost could not be obtained. Standard cost says nothing about whether the previous job was profitable.

**"not checked against shop load".** This caveat accompanies a stated lead time whenever there is no planning export to test the date against.

**Controlled template unavailable.** This flag is raised when the plant's own quote template cannot be used. The quote then follows a neutral structure that includes every required section.

**ROM and budgetary estimate.** These are two names for one outcome, used when there is no drawing and only text specs exist (path A). The internal cost-basis sheet says ROM. The customer document presents a budgetary estimate and includes nothing about method. Such a price is never a firm quote, even after an override.

**"default threshold, not plant-set".** This text is printed for the 15% variance threshold that applies when the Plant context contains no machining data. The same gap leaves the skill without plant setup values, tool-change values or a cell map.